**How can I recognize from an error that a Claude model simply can't stop thinking?**

Look for a 400 response from the Claude API that names your thinking type as unsupported and then points you to adaptive thinking and low effort:

```text
"thinking.type.disabled" is not supported for this model. Use "thinking.type.adaptive" and to minimize thinking, set "output_config.effort" to "low".
```

That text comes from a model that always thinks. Sending `"between_tools"` to such a model produces the same message, with `between_tools` appearing where `disabled` does above. Code that matches on the string should therefore allow for either name. Neither type works on an always-thinking model, so drop the `thinking` parameter and lower effort, or choose a model that can turn thinking off.